Every few weeks, someone at a fleet of bike-rental apps opens another Claude Platform workspace for a new city's support bot. The platform lead keeps a wiki checklist of storage and encryption choices to copy by hand, and people skip lines.

Enterprise Frontier Safeguards (EFS), which is in beta, has a setting that replaces the checklist. An organization can set one organization-wide policy so that new workspaces use EFS controls, and the policy is where the lead selects the settings those workspaces get. This part of EFS setup is optional.

The lead opens the Data retention page in the Claude Console, selects **Organization** at the top, and fills in **Policy for new workspaces**. The city workspaces that were created earlier keep their settings, because the policy covers only new ones.